**Manifest says the skill has `invoice.md`. The folder listing from the MCP server doesn't show it. Which one do I believe?**

Believe the listing about whether the file is still available. In SEP-2640, the MCP Skills Extension (Final, created 2026-04-23), a skill's entry is a point-in-time snapshot, and its `resources` manifest can fall out of date. A child that appears in the manifest but is absent from the `resources/directory/read` result is a file the server no longer serves. Trying to read it will fail.

Recover by refreshing the entry: call `skills/get` with the URI of the skill's `SKILL.md`. This is the same refresh used when a file has been added, and a changed `resources` set means any persisted content-bound approval has to be obtained again.